**I assumed that a CTO like Joel Hron at Thomson Reuters would only use Anthropic's tools for coding. Is that right?**

No, his use goes beyond code. According to Anthropic's July 8, 2026 article on Thomson Reuters, Hron turns to Claude Cowork to take on the perspective of a CFO or a strategy officer and to pressure-test ideas. That sits alongside his technical use of Claude Code, which he relies on to get up to speed on codebases he hasn't touched in months. Claude Cowork also has other users at the company: the article said that product, operations, and business teams across Thomson Reuters use it for process automation and light prototyping.